**Could someone paste a curl command for listing federation issuers? Also, do I have to send a version header?**

This calls the Claude API's List Federation Issuers endpoint:

```bash
curl https://api.anthropic.com/v1/organizations/federation_issuers \
    -H 'anthropic-version: 2026-10-21' \
    -H "Authorization: Bearer $ANTHROPIC_API_KEY"
```

The `anthropic-version` header is optional on this endpoint, and the command above sets it to `2026-10-21`.

Be careful with the variable name. Although it's called `$ANTHROPIC_API_KEY`, the bearer token has to be an OAuth access token with the `org:admin` scope. Admin API keys are not accepted. Get the token from `ant auth login --scope org:admin` or from a workload identity federation rule.